When should a Windows app start and stop rendering each video with the Zoom Video SDK Canvas API, which draws video straight into a window? The partner-built Zoom plugin in `anthropics/knowledge-work-plugins` gives three moments in its rendering example. The local user's own video is subscribed once the session is joined, in `onSessionJoin`. A remote user's video waits until it is actually on, so it is subscribed in `onUserVideoStatusChanged` under the condition `status.isOn == true`. A departing user is unsubscribed in `onUserLeave`.

```cpp
ZoomVideoSDKVideoStatus status = user->GetVideoPipe()->getVideoStatus();
if (status.isOn) {
    m_videoManager->SubscribeToUser(user);
}
```